**Two lifetimes for a mid-conversation instruction**

Some instructions given to Claude partway through a conversation should last until the end, such as a new coding standard. Others matter for a single reply, such as a note that the current reader is in a hurry. The Claude Messages API handles both with a `role: "system"` entry in `messages`, and the `clear_at` field selects the lifetime.

Two terms describe what happens to such a message on a given request. It *renders* when the model receives its text. It is *cleared* when it still occupies its slot in the `messages` array but the model is no longer given its text.

| `clear_at` | Behavior |
|---|---|
| `"never"` (the default) | Renders at its position on every request that includes the message |
| `"next_user_message"` | Turn-scoped: renders for one turn, then remains in the history at no token cost |

Leaving the field out therefore produces the lasting kind. A developer who wants a temporary instruction has to ask for it explicitly, and must also send the beta header `mid-conversation-system-clear-at-2026-08-21`, because turn scoping is in beta.

Turn scoping has no separate availability list. It is offered on the models and platforms that support other mid-conversation system messages. The models are `claude-fable-5-2`, `claude-mythos-5-2`, `claude-fable-5-1`, `claude-mythos-5-1`, `claude-fable-5`, `claude-mythos-5`, `claude-opus-5-6`, `claude-opus-5-5`, `claude-opus-5`, `claude-sonnet-5-6`, `claude-sonnet-5-5`, `claude-haiku-5-5` and `claude-opus-4-8`. The platforms are the Claude API, Amazon Bedrock (on `bedrock-runtime`, through InvokeModel only, not Converse), Claude Platform on AWS, Claude Models on Google Cloud (Anthropic managed or Google managed) and Microsoft Foundry.